**Q: Surely Claude Sonnet 5.6 just ignores an old `budget_tokens` setting? I'd like to leave our shared config alone.**

It doesn't ignore it. Claude Sonnet 5.6 rejects `thinking: {"type": "enabled", "budget_tokens": N}`, and the request fails with a 400 error:

```text
"thinking.type.enabled" is not supported for this model. Use "thinking.type.adaptive" and "output_config.effort" to control thinking behavior.
```

Your config therefore has to change for requests to `claude-sonnet-5-6`. Remove the fixed budget, then send `thinking: {"type": "adaptive"}` or omit `thinking`. With adaptive thinking, the model determines when and how much to think. To influence the amount, set `effort` in `output_config`, which is the only request parameter that controls how much Sonnet 5.6 thinks.